Error alerts fire now and then from a recipe-development assistant. The developer's code treats any unanswered tool request as a failure, and some responses end right after the model asked a stronger model for help, with no answer attached.

Those responses are paused turns. The assistant uses the advisor tool on the Claude Messages API (type `advisor_20260301`, beta header `advisor-tool-2026-03-01`), where the executor model doing the task consults a server-side advisor model. An advisor call can be left dangling. If no client `tool_use` block in that turn is waiting on the application, the response carries `stop_reason: "pause_turn"` and a `server_tool_use` block without a result.

The handler should recognize that stop reason and resume the turn, and the advisor runs upon resumption. One case differs: when the executor also called one of the app's own tools in that turn, the stop reason is `"tool_use"`.